On a developer's own machine, Claude Code signs requests to Claude Platform on AWS with SigV4 using AWS credentials from the standard locations, and it accepts whichever method put them there. The credentials should be in place before Claude Code is launched. For a developer who has an SSO profile, the steps are an AWS CLI login followed by setting `AWS_PROFILE`:

```bash
aws sso login --profile my-profile
export AWS_PROFILE=my-profile
```

Here `my-profile` stands for the name of the developer's profile.